A data analyst building an engineering dashboard wants to see which numbers another company tracked after putting AI agents into daily coding. Anthropic's Claude Enterprise case study on League, a healthcare company, reports two relevant ones. First, the share of League's code that is AI-authored climbed from roughly 70% to 98% in the four months after the Accelatron, a 48-hour backlog-to-production event held in March. League tracked that share on its engineering metrics platform. Second, League's engineers merged roughly two to three times as many pull requests per week as before the Claude rollout. This 98% measures AI-authored code and is distinct from the 98% Claude adoption figure that the case study also reports for League.